A safety coordinator has seen hazard warnings buried beneath introductions, and she asks what sits at the very top of the plant's morning page.

In the `daily-production-report` skill of Claude for Manufacturing, safety comes first, directly under a title naming only the site and production day, such as *"Fairview: morning report, 31 Aug"*. The lockout lines always lead. Any safety-flagged breakdown diagnosis record follows, then a section headed exactly "Blocked — safety status unknown", which lists the diagnosis records held out of the rankings. Each of those two appears when it has content.

The freshness banner, which shows source ages, is required directly under the safety blocks and is never a footnote. It states the shifts the day actually holds. A day with fewer shifts than usual says so and is not a complete plant day.